Biopharma OS is the DrugBank product that the DrugBank plugin brings into Claude. According to DrugBank's listing in the Claude marketplace, it was built from decades of continuous curation and links scientific data with commercial data in one deeply connected knowledge graph. The listing also claims that the results it gives are deterministic and that a user can trace each of them back to its source.